Prompt caching on Claude Sonnet 5 has three prices, each per million tokens (MTok). A 5-minute cache write costs $2.50, a 1-hour cache write costs $4, and a cache read costs $0.20. The read price equals 10% of Claude Sonnet 5's $2 base input price. That percentage is not universal, because cache read pricing varies by Claude model.